**How do I get a nicer title than "acme-design-system" for our users?**

*I'm new to plugins. Our design system shows up in Claude Desktop on 3P with hyphens and lowercase letters.*

Add `displayName` to the plugin's `.claude-plugin/plugin.json`. That field holds the title users see, and without it they see the plugin's name. A complete file looks like this:

```json
{
  "name": "acme-design-system",
  "displayName": "Acme Design System",
  "version": "1.0.0",
  "description": "The Acme brand."
}
```

Leave `name` alone: it has no spaces and must match the plugin's name in the marketplace's `marketplace.json`. Raise `version` whenever you change the files. For a marketplace in Git, an update also means changing the commit in your organization's settings.